**`timeout: 7200000` and where it fits**

The `timeout` value on a backgrounded `Bash` call is given in milliseconds and has to be long enough for the whole eval run. In `/claude-api hillclimb`, where a Claude-powered app is scored repeatedly against a fixed eval, 7200000 ms is normally the most it can be. A launch that uses that ceiling carries these two settings:

```
run_in_background: true
timeout: 7200000
```

Leaving the setting out is risky, since a background command without one may be stopped after 30 minutes.